**What type goes in a Sorbet `sig` for "any Claude message object"?**

*Typed Ruby codebase, about to adopt SDK v2.*

Write `Anthropic::MessageParam::Variants`, or `BetaMessageParam::Variants` for beta messages. In the Claude Ruby SDK v2 (API version `2026-10-21`), it stands for the three role classes: user, assistant, and system.

```ruby
sig { params(message: Anthropic::MessageParam::Variants).void }
```

Two older spellings stop working under Sorbet. `Anthropic::MessageParam` used as a type no longer accepts an instance, and `MessageParam::OrHash` has been removed. Each of the three role classes has an `OrHash` of its own, such as `Anthropic::UserMessageParam::OrHash`.